**`/plugin` and Configure options in Claude Code 2.1.336**

The `/plugin` command in Claude Code was adjusted in version 2.1.336 (December 3, 2026) to offer Configure options less often. It stopped offering Configure options for plugin options that have a single choice when that choice is already the default. One exception applied: the change did not cover a plugin that has command hooks.